`developer`, `billing`, `claude_code_user`, `user` and `admin` make up the organization roles in a Claude Console organization. Every one of them grants Playground access, and `user` grants nothing beyond that. The `claude_code_user` role adds Claude Code, `developer` adds management of API keys, and `billing` adds management of billing. An `admin` holds each of those permissions and can manage users as well. Claude Enterprise organizations use a separate set of roles, so this list holds for Console organizations only.